A ticketing system for an IT help desk displays Claude's suggested reply as it is written and must enable the "Send" button only once the reply has ended without an error. The team's Java code chains futures everywhere, and nobody wants an anonymous class in the middle of it.

Async streams in the Anthropic Java SDK can report their ending through a future. After `subscribe()`, call `onCompleteFuture()` and attach `whenComplete`. A non-null `error` argument means that the stream failed, and a null one means that all chunks have arrived.

```java
client.async().messages().createStreaming(params)
    .subscribe(chunk -> IO.println(chunk))
    .onCompleteFuture()
    .whenComplete((unused, error) -> {
        if (error != null) {
            IO.println("Draft failed");
        } else {
            IO.println("Draft complete, enable Send");
        }
    });
```

This chain is an alternative to passing `subscribe()` an `AsyncStreamResponse.Handler` with `onNext` and `onComplete` methods. `params` is a `MessageCreateParams`, and `IO.println` becomes `System.out.println` before JDK 25.